Someone who is approached with a chance to participate in an investment in Anthropic should start from the assumption that the offer is invalid. An indirect arrangement, such as a fund that promises to get access on the investor's behalf, deserves the same assumption as a direct offer of shares. Anthropic sums up this position for would-be investors in the phrase "Invest at your own risk."